**`rm` or `rmdir` on `/` and `$HOME` in Claude Code**

An `rm` or `rmdir` command aimed at `$HOME`, `/` or another critical system directory falls under Claude Code's dangerous-path safety check. Before April 20, 2026, one mechanism let these commands skip that check. Claude Code 2.1.116 closed the gap as a security fix, and the mechanism that lost its bypass was sandbox auto-allow.